**For a tool where Claude points at part of an image, I planned to use 0–1 fractions of width and height. That seems cleaner. Good idea?**

Use pixels instead. Claude works best with absolute pixel coordinates. Anthropic's vision coordinates guide recommends explicitly asking Claude for pixel coordinates, and it recommends against normalized (0–1) coordinates. The Claude Cookbook's zoom tool, which runs on claude-fable-5 and magnifies a requested image region, follows this advice: Claude names a region as (x1, y1)–(x2, y2) in pixels.

There is one catch to plan for. The pixel positions refer to the image Claude saw, after the Claude API automatically scaled down anything over the model's limits. Resize the image yourself before uploading, so that the coordinates map 1:1 onto the copy you hold.